`user.message` and `user.define_outcome` are the two event types that can serve as the initial event of a scheduled deployment in Claude Managed Agents (beta). At least one initial event is required, and it starts the work of every session the schedule launches. When the deployment is defined in a file for `ant apply`, the text below the frontmatter is turned into the `user.message`. An initial message looks like this:

```json
{
  "type": "user.message",
  "content": [{"type": "text", "text": "Run the weekly compliance scan."}]
}
```